A travel startup is about to restore last night's backup for its itinerary-planning agents. The developer on call plans to shut down only the customer-facing web app and wonders whether that is enough to keep new work from beginning.

On self-hosted Claude Managed Agents, more has to stop, because a restore undoes pauses made after the backup. Before restoring, stop three things: your own workers, the applications that call the server, and whatever starts sandboxes.

What starts sandboxes depends on the deployment:

* **Docker Compose:** stop the `sandbox` service.
* **Kubernetes:** scale each `cma-dispatcher` Deployment to 0.

Kubernetes needs one more action. Scaling the dispatchers to 0 leaves sandbox pods that already exist running. If the startup suspects a particular sandbox, such as one used by a planner that was behaving badly, it must stop that sandbox separately.